The crm-autopilot skill, part of Anthropic's small-business plugin, has Claude write the summary of a sales call in three to five lines. The skill's reasoning is that the transcript stays available, but the summary is what gets read. Everything in the summary should either change what the business owner does next or explain why the deal might not close.